# Whose account does Claude Tag use?

Claude Tag is Claude working in a team's Slack channels, available on Team and Enterprise plans. In the team's other tools it signs in with its own account, so it acts as itself and not as the person who tagged it. The setup flow doesn't ask for these tools; access to them is given after launch.

Two similar words name two kinds of sign-in.

A **connection** belongs to Claude Tag. Any tool connected on the Claude Tag admin page becomes one. A workspace or a channel shares it, and every action taken through it is recorded under Claude Tag's name, which supports audit and revocation.

A **connector** belongs to a person. It is a tool on that person's own claude.ai account, private to them, and it is used in their one-to-one direct messages (DMs) with Claude Tag.

There is one crossover. When a member asks for a task in a channel or a group DM, Claude Tag can offer to use that member's connectors for it. It does so only after the member allows it, and never for a request from somebody else. Apart from this, the boundary holds in both directions: personal connectors don't carry out a channel's shared work, and a channel's connections don't follow anyone into a DM.

Before Claude Tag can do a channel's shared work in a tool, it therefore needs an account of its own there. Usually that is an email address Claude Tag can be invited with. Some tools that don't support email accounts offer service accounts, which do the same job. Where Claude Tag has no account in a tool yet, a member's own connector to that tool can still serve that member's requests once they allow it.